A finance analyst can see a forecasting plugin in Claude that a colleague in facilities can't find anywhere. The admin of their Claude Enterprise organization wants to trace which setting decides what each person gets.

Every plugin in an organization marketplace has an org-wide installation preference: Installed by default, Available to install, Required or Not available. By default, each group inherits that preference. When an admin sets a group-level override, it replaces the org-wide setting for members of that group. The resolution order is group setting first, then org-wide setting, then marketplace default.

So the admin checks the plugin's "Group access…" entry in Organization settings > Plugins & skills first. An override for the Finance group would explain the analyst's access, while the facilities colleague, whose group has no override, follows an org-wide "Not available."